A tech lead wants Electron tests to run for everyone on the team, so he commits `"allowNestedUserNamespaces": true` under `sandbox` in the repository's `.claude/settings.json`. Nothing changes on anyone's Linux machine.

Claude Code (v2.1.305 or later) accepts a `true` for `sandbox.allowNestedUserNamespaces`, the key that lets sandboxed commands on Linux and WSL2 create user namespaces, from three places only: `~/.claude/settings.json`, JSON passed with `--settings`, and managed settings deployed by the organization. A `true` in a project's `.claude/settings.json` or `.claude/settings.local.json` is ignored. In a session where `CLAUDE_CODE_SUBPROCESS_ENV_SCRUB` is set to `1`, a `true` is ignored from every source.

A `false` is treated differently: it counts from any file, following settings precedence. The lead's options are to have each developer set the key in user settings or to ask an administrator to deploy it. Either way, `true` loosens Bash sandboxing.